Whenever Amara, a small-business owner, wanted a different model's take on a marketing plan, she opened a fresh Claude chat and pasted in the whole discussion so far. It was slow, and she lost track of which thread was current.

A new chat is not required. In Claude, the model can be changed at any point within a chat, and the change takes effect with Claude's next response. Amara can stay in the same conversation, click the model name next to the send button, and choose a model, or click "More models" for additional options. On the Free, Pro, and Max plans, Claude Haiku 4.5 has not been among the choices since October 29, 2026, when Anthropic removed it from the model selector in chat, Claude Cowork, and Claude Design and Claude Haiku 5.5 replaced it.